An empty field or a progress note may be what your code finds at the start of a Claude Sonnet 5.5 response in place of the reply. The empty case arises with adaptive thinking, whose default `display: "omitted"` leaves the content blank. The progress-update case can occur with `between_tools`, the mode without up-front thinking. Reading content by block type handles both, since in each case the leading item is a `thinking` block.